A cleanup job that browses the threads of a Claude Managed Agents session and archives some of them might seem to call for `ArchiveSession`. On Claude Platform on AWS that is the wrong IAM action. The thread archive call, `POST /v1/sessions/{id}/threads/{id}/archive`, is authorized by `UpdateSession`. The browsing half of the job, which lists threads, reads a thread, or fetches a thread's events or stream with `GET`, is authorized by `GetSession`.